Daniel, a QA engineer, wrote a testing guide for Claude with a long, chatty summary that mentions tests only in its fourth sentence. As other teams added dozens of guides of their own, Claude began passing his over.

His guide is a Claude Code skill, and Claude decides whether a skill applies from its name and description. Names always load, but when there are many skills, some lose their descriptions entirely, which can strip out the keywords Claude relies on. Descriptions should therefore be short and should lead with words that a request would contain, like "writing or modifying tests in `packages/api/`".

A compact version at the top of `packages/api/.claude/skills/api-testing/SKILL.md` looks like this:

```markdown
---
name: api-testing
description: Testing patterns for the API package. Use when writing or modifying tests in packages/api/.
---
```

Keeping the overall list of skills small addresses the same problem from the other side.